A long tool conversation on the Claude API might hit unparseable streamed JSON on turn 2 and again on turn 9, and those separate incidents should not add up to a fatal error. A Python manual loop avoids that by clearing its counter whenever `get_final_message()` succeeds. Back-to-back failures of a single turn do accumulate:

```python
except ValueError:
    json_retries += 1
    if json_retries > 2:
        raise
    continue
```

Two retries are allowed, and the third straight failure re-raises. An API error never reaches this branch, being a different exception type from `ValueError`. The counter doing the work is `json_retries`.